**URL-encoding `serverName` and `version` in the MCP Registry REST API**

`serverName` and `version` are URL path parameters in the MCP Registry REST API, which is currently in preview. They appear in routes such as `GET /v0.1/servers/{serverName}/versions/{version}`, and they must be URL-encoded before being placed in the path. The server name `io.modelcontextprotocol/everything`, for example, is written as `io.modelcontextprotocol%2Feverything`:

```bash
curl "https://registry.modelcontextprotocol.io/v0.1/servers/io.modelcontextprotocol%2Feverything/versions/latest"
```

Here the special version `latest` asks for the latest version of that server.